**Claude 3.5 Sonnet as judge: what counted as correct**

Claude 3.5 Sonnet, the judge model in the recorded end-to-end evaluation of the Claude Cookbook guide on retrieval augmented generation (published July 2, 2024), graded on substance. It typically marked a generated answer correct despite different wording or formatting, extra detail that contradicted nothing, or an omitted supplementary detail. The condition was that the answer neither contradicted the Correct Answer, the reference for the question, nor missed critical information. This was typical behavior rather than a fixed rule: one answer with extra unverified claims was marked incorrect.